**Which Linked billing mistakes can you take back?**

Linked billing, a beta on Claude Platform, lets customers pay for the Claude usage in your product through their own Claude organization. You configure it on an OAuth app in the Claude Console. Its setup mistakes sort into three groups by how much can be recovered.

**Fixable on the spot: no default workspace.** Linking ends with your back end trading a one-time code for a connection to the customer's organization. If the app has no default workspace, the trade is refused with `unauthorized_client`. The code is not spent by that refusal. Set the workspace, then submit the identical code again before its 5 minutes are over.

**Disruptive: touching the operator service account.** The operator is the one non-human account in your organization that may bill linked customers. After customers have linked, the damage depends on the action. Swapping in a different account stops customers' OAuth tokens from billing. Archiving the account is broader, because nothing can bill as your app afterward.

**Permanent: two actions with no undo.**

- Archiving the default workspace, where requests made with customers' access tokens run, revokes every OAuth token running there. The archive can't be reversed, so leave that workspace alone from the first linked customer onward.
- Removing `org:billing_attribution` from the **Permissions** tab is final. That scope is deprecated and may still be listed on some apps. It is easy to confuse with `billing:attribution`, which is the scope that should be turned on under **Billing** in a correctly configured app.